**Troubleshooting: `was found without a corresponding ... block` on the Claude API**

**Meaning.** A server tool call appears in a response as a `server_tool_use` or `mcp_tool_use` block. Until a result block exists for it, the tool is still waiting to run. This error, in which `...` marks text that varies, says that your follow-up request prevents the waiting tool from running.

**Evidence to collect.** You need the full error message and the `stop_reason` of the previous response. Work through the cases in order and apply the first that matches.

1. **Look at how the message ends.** An ending of ``but no `<name>` tool was provided`` or `is not available after the last message` means the request has stopped defining the tool. The `<name>` placeholder is the tool's name, `web_search` for example. Resend the `tools` array used before. For an MCP tool, resend the same `mcp_servers` too.
2. **Check for a `stop_reason` of `tool_use`.** Here the user message carried something after its `tool_result` blocks, the blocks that return your client tools' output. Remove the extra content. What remains should be one `tool_result` for each client `tool_use` block and nothing more.
3. **Check for a `stop_reason` of `pause_turn`.** A user message was added after the paused response. Delete it. The last item in the request must be the paused response itself, sent as an `assistant` message.

**Why order matters.** A request that drops the tool definition also has some previous `stop_reason`, so it could look like case 2 or 3. The message ending is checked first.